**One file to check, then the whole codebase**

Fatima, a tech lead, first asked Claude Code to review a single configuration file. Now her manager wants the entire codebase audited, with each finding double-checked before anyone reads the report.

The first job suits a subagent, an isolated worker that returns a summary. Subagents handle quick, focused jobs such as researching a question, verifying a claim or reviewing a file.

The audit suits a dynamic workflow, a script Claude writes that runs many subagents in the background and returns one result. Choose one when a job outgrows a handful of subagents or when findings should be cross-checked before you see them, as with a codebase-wide audit, a large migration or a plan drafted from several angles. To start one, ask for a workflow in the prompt. Fatima writes, in her own words:

```
Use a workflow to audit this codebase and cross-check each finding.
```